**My browser shows Auto and Manual in Claude, but my Android phone shows Automatically approve and Manually approve. Are there four modes?**

There are only two. Claude's permission mode, the setting that controls when Claude asks before it acts, has the options **Auto** and **Manual**. In Cowork, the mobile apps, and admin settings, the same modes carry longer names:

* **Automatically approve** is Auto: Claude keeps working without stopping to ask about each step, with automated safety checks before most actions.
* **Manually approve** is Manual: Claude asks before using new tools or opening new sites, though connector tools set to **Always allow** can still run without asking.

An admin reading the organization's settings and a member reading the message box on the web are therefore talking about the same pair of modes.